**Q: I'm building an MCP server for room bookings. Wouldn't it be tidier to have a single tool that searches for a room and books it too?**

Keep the two apart: an MCP server should put reading data and changing data in separate tools. The reason is confirmation. In chat, when Claude is in Manual mode, it asks the person to confirm before it uses a tool. That person can choose to always allow a tool that only reads data, such as `find_available_rooms`, while still confirming every call to `book_room`.

A combined tool removes that choice. Always allowing searches would allow bookings as well, and the alternative is confirming every search. With two tools, lookups can run freely and each change still gets the person's approval.